**Errors from `CLAUDE_CODE_PLUGIN_DIRS` or `reloadPlugins()`**

Two plugin errors in Claude Code can share a cause. In the first, Claude Code quits at startup and tells the user to unset `CLAUDE_CODE_PLUGIN_DIRS`, the environment variable that names a plugin folder (v2.1.280 or later). In the second, an Agent SDK application calls `reloadPlugins()` with folders in `addPlugins` and gets an error, though the session stays up with its existing plugins (v2.1.301 or later). Both happen when the organization has turned on the managed setting `disableSideloadFlags`.